# How Azure workloads reach the Claude API through Microsoft Entra ID

Workload Identity Federation (WIF) lets an Azure workload authenticate to the Claude API with an identity that Azure already manages. The workload presents a JSON Web Token (JWT) issued by Microsoft Entra ID, sends it to `POST /v1/oauth/token`, and receives a short-lived Anthropic access token that begins with `sk-ant-oat01-`. Calls to Claude then use that access token.

Four steps make this work, and they keep the same shape on every Azure platform:

1. **Audience.** One app registration in the Entra tenant stands for the Claude API. All workloads in the tenant request their Entra tokens for it.
2. **Platform identity.** The workload is given an identity that suits the place where it runs.
3. **Anthropic configuration.** An administrator registers the tenant's Entra issuer, creates a service account, and writes a federation rule that matches the token's claims.
4. **Runtime exchange.** The running workload trades its Entra token for the Anthropic token.

The second step is where platforms diverge. VMs, VM Scale Sets, App Service, Functions, and Container Apps use a managed identity. Azure Kubernetes Service (AKS) uses Entra Workload Identity. Anthropic sees the same essentials from either path: the tenant-specific Entra issuer, and the managed identity's object ID in both `sub` and `oid`. The paths differ only in how the workload obtains its token.

Several things must be in hand before starting. The Azure subscription must allow you to assign managed identities, or to configure Entra Workload Identity on AKS. In the Entra tenant you need the right to create one app registration and its service principal. You need the tenant ID, shown in the Azure portal under **Microsoft Entra ID → Overview → Tenant ID**. In the Claude Console, you need permission to create service accounts, federation issuers, and federation rules for your Anthropic organization.